Getting one of Anthropic's starter projects for the Claude API running generally takes five steps. You clone the repository, move into the directory of the project you want, and install the dependencies it requires. After setting your Claude API key as an environment variable, you run the application. This is the general pattern for the claude-quickstarts repository, where every quickstart also comes with a README and setup instructions of its own.